Pinning a session to one version of an agent in Claude Managed Agents requires more than the ID string that `OfString` accepts. The Anthropic Go SDK offers a typed variant of `anthropic.BetaSessionNewParamsAgentUnion` that carries both the ID and the version. Its name depends on the installed release: `OfBetaManagedAgentsAgents` through Go SDK 2.16.0, and `OfBetaManagedAgentsAgent` in releases after that.

```go
// pinned is the agent version the session should run on
params := anthropic.BetaSessionNewParams{
    Agent: anthropic.BetaSessionNewParamsAgentUnion{
        OfBetaManagedAgentsAgent: &anthropic.BetaManagedAgentsAgentParams{
            ID:      agent.ID,
            Version: anthropic.Int(pinned),
        },
    },
}
```